**A 404 right after creating a service account**

A script creates a service account in a Claude Console organization, immediately grants it a workspace role, and receives a 404. A listing made seconds later might also leave out the new object. Both symptoms can be a brief delay in the Admin API's service account endpoints, and the remedy for the 404 is to wait and try again. With the Anthropic Python SDK (1.1.0 or later) and the required `org:admin` OAuth token, catch `anthropic.NotFoundError` around the call.

```python
import time
import anthropic

for attempt in range(6):
    try:
        grant = client.beta.organization.service_accounts.workspaces.add(
            service_account.id, workspace_id=workspace.id, workspace_role="workspace_developer"
        )
        break
    except anthropic.NotFoundError:
        if attempt == 5:
            raise
        time.sleep(5.0)
```